**Our Google Cloud project has its own data retention setting. Surely that blocks Anthropic's ZDR from applying there?**

Don't count on it. On Claude Models on Google Cloud (Google managed), a project's data retention setting in Google Cloud might not prevent zero data retention (ZDR) from applying. After your company accepts the Platform Zero Data Retention terms, ZDR can cover every project linked to your company. That includes projects linked later, whether you link them or Anthropic does. It might also reach models outside the ones your terms cover.

Plan before you accept, because there is no undo on your side: you can't reverse ZDR on this platform, and your Anthropic account team might be unable to reverse it too.